Hamid, an IT administrator, was chatting privately with Claude and asked for the settings link, expecting the page he had used to edit instructions for the help desk channel. The link he received went somewhere else.

That is how Claude Tag behaves in a direct message. He had sent:

```text
@Claude !configure
```

In a channel, this command returns a link to that channel's Configure page on claude.ai. A DM with Claude has no per-channel settings, so Claude replies there with a link to Claude Tag admin settings instead, at https://claude.ai/admin-settings/claude-tag.

To reach the help desk channel's Configure page, Hamid runs `@Claude !configure` in that channel, or opens the **Configure** link in the footer of a Claude reply there.